**Q: How do I get my Claude Managed Agents deployment to run on its own every weekday using Terraform? Can I skip the timezone?**

Set the optional `schedule` argument on the `anthropic_beta_deployment` resource of the Anthropic Terraform provider. It defines a recurring cron schedule, and when it is present the deployment fires automatically. You cannot skip the timezone: once `schedule` is set, both the expression and the timezone are required. The documented example uses this block:

```terraform
schedule = {
  cron = {
    expression = "0 9 * * 1-5"
    timezone   = "America/Los_Angeles"
  }
}
```

That expression means 9:00 on Monday through Friday in the Los Angeles timezone. A schedule adds no spending limit, and without the separate `budget` argument, sessions have no spend cap of their own.